# How to stand up a remote MCP server in TypeScript

These steps follow the TypeScript scaffold in the `build-mcp-server` skill, part of the mcp-server-dev plugin in the anthropics/claude-plugins-official repository. MCP (Model Context Protocol) servers expose tools to a model; this one is reached over streamable HTTP.

**1. Install the packages.**

```bash
npm init -y
npm install @modelcontextprotocol/sdk zod express
npm install -D typescript @types/express @types/node tsx
```

**2. Create the server object in `src/server.ts`.** The first argument to `McpServer` holds the name and version. The second holds `instructions`, which are hints on tool use; the example steers the model toward searching first, since item IDs cannot be guessed.

```typescript
import { McpServer } from "@modelcontextprotocol/sdk/server/mcp.js";
import { StreamableHTTPServerTransport } from "@modelcontextprotocol/sdk/server/streamableHttp.js";
import express from "express";
import { z } from "zod";

const server = new McpServer(
  { name: "my-service", version: "0.1.0" },
  { instructions: "Prefer search_items before calling get_item directly — IDs aren't guessable." },
);
```

**3. Register tools, then serve them through Express.** Setting `sessionIdGenerator` to `undefined` makes the transport stateless. The app takes its port from the `PORT` environment variable and falls back to 3000.

```typescript
const app = express();
app.use(express.json());

app.post("/mcp", async (req, res) => {
  const transport = new StreamableHTTPServerTransport({
    sessionIdGenerator: undefined, // stateless
  });
  res.on("close", () => transport.close());
  await server.connect(transport);
  await transport.handleRequest(req, res, req.body);
});

app.listen(process.env.PORT ?? 3000);
```

**4. Try it by hand.** With the server running, launch the MCP Inspector, a tool that can attach to any transport and exercise tools interactively:

```bash
npx @modelcontextprotocol/inspector
```

Its interface opens on localhost:6274. Choose "Streamable HTTP", paste `http://localhost:3000/mcp`, and click Connect.